A 403 response naming a blocked host is what a Claude Managed Agents (beta) cloud sandbox receives when its request on port 80 or 443 is refused because that host is not allowed. An environment can allow zero hosts while the session keeps its attached files, memory stores and GitHub repositories. That configuration is `limited` networking with the other networking fields left unset.